Steering and interrupting are the two ways to influence a Claude Managed Agents (beta) session while it is running. Steering means sending additional user events, which are user messages from the application, to guide the agent as it works. Interrupting is used to make the agent change direction. Both belong to the final step of the workflow, after the session has started and the first events have been sent.